The model ID of Claude Opus 4.8 takes three forms, depending on the platform. The plain form applies everywhere outside Amazon Bedrock, which adds a prefix.

| Where | ID |
| :-- | :-- |
| Amazon Bedrock | `anthropic.claude-opus-4-8` |
| Amazon Bedrock (bedrock-runtime) | `global.anthropic.claude-opus-4-8` |
| Claude API, Microsoft Foundry, Claude Platform on AWS, Claude Models on Google Cloud (Google managed and Anthropic managed) | `claude-opus-4-8` |

Claude Platform on AWS belongs in the last row, with no prefix.